A build engineer named Sofia wrote a test script that waits for Claude's answer in a file, but the file never shows up. Her script runs in a CI container, while the machine executing the sessions sits in a different cluster.

The end-to-end test recipe for Claude Code self-hosted environments (public beta on Team and Enterprise plans) expects a different layout. It assumes an environment and a runner, the process that runs the sessions, are already set up, and that the CI job starts the runner process on the same host as the test script. The reason is the read-back: a Stop hook installed on the runner writes each turn's final reply to a local file, and the script reads that file.

Sofia can have her CI job start the runner beside the script. Keeping test runners on separate infrastructure is a distinct case, known as remote test runners.